**Q: My team has Notion and Confluence connected, but not Google Drive, Microsoft 365 or Box. I believe Brand Voice discovery still runs in that setup and just warns us. Do I have that right?**

Yes. The `/brand-voice:discover-brand` command in Tribe AI's Brand Voice plugin for Claude Cowork calls Google Drive, Microsoft 365 and Box the primary file storage platforms. Notion and Confluence count as document platforms, so discovery is not stopped in your setup. With no primary file storage connected, the command tells Claude to warn: "None of your primary file storage platforms are connected. Brand documents frequently live on these. Discovery will proceed but results may have significant gaps."